**What the type `plugin_marketplace_validation_report` covers**

A response with `"type": "plugin_marketplace_validation_report"` comes from either `validate_repository` or `validate_archive`, the two endpoints of the Claude Enterprise Plugins API that preview a marketplace synchronization. Its format is identical for both. It answers three questions: is `marketplace.json` well-formed, which plugins would be skipped and for what reason, and which plugins carry warnings. Faults in the content are described inside this object and do not turn into HTTP errors. That holds even for a repository or archive that could not be read at all, where the request still succeeds and `valid` is `false`.